**Q: We don't use prompt caching at all. Would our rates differ between Claude Fable 5 and Fable 5.1?**

No. Base input is $10 and output is $50 per MTok (million tokens, in USD) on both Claude Fable 5 and Claude Fable 5.1. The limited-availability Claude Mythos 5 and Claude Mythos 5.1 carry those rates too.

If you adopt prompt caching later, writes also match across all four models: $12.50 per MTok for the 5-minute cache and $20 per MTok for the 1-hour cache. Cache reads are the single difference. Cache hits and refreshes cost $0.25 per MTok on Claude Fable 5.1 and Claude Mythos 5.1, against $1 per MTok on Claude Fable 5 and Claude Mythos 5. The 5.1 models read from the cache at a quarter of the price.